Async tools on the Claude API are slow tool calls that you answer right away with `status: "running"`, sending the real result later. The SDK tool runner (beta) doesn't support them, so they need a manual loop. That loop has one special rule: it does not stop at a `stop_reason` of `end_turn` while a call is still running, because it has yet to send the call's result.